The security lead at a water utility has a small team and an established set of tools for operations, incident response and threat intelligence. She wants stronger AI help, preferably inside what her analysts already run.

Anthropic's plan for teams like hers goes through vendors. It argues that the fastest way to reach defenders of hospitals, utilities, financial systems and the software supply chain is to integrate Mythos-class models into the tools they already use. As of August 21, 2026, Anthropic was working with cybersecurity technology and services partners to build Claude Mythos 5 into their products and services. Many of those partners had already built cyber products on Claude Opus that help teams triage alerts, identify threats and remediate vulnerabilities faster.

She should not assume her vendor has it yet: Anthropic described the work as early and said it expected it to expand over time.